Consider three files given to a Claude agent. An instruction file that the developer alone controls may be sent in a system message, because Claude follows that as the developer's instruction. A checklist the user expects Claude to follow may be sent in a user message. A `CLAUDE.md` or `AGENTS.md` that other people can edit, or stored memory, which the user would not expect Claude to trust, fits neither place, nor `system` in a new conversation. From its first version onward, it is delivered exclusively as the content of a `tool_result` block.